The prompt caching page for the Claude API, `https://platform.claude.com/docs/en/build-with-claude/prompt-caching.md`, goes well beyond the use of `cache_control`. It states the cache durations, explains pre-warming and what pre-warming rejects, and says what invalidates the cache. The timing of concurrent requests has coverage there too, as do the pricing benefits of caching and examples of how to implement it.